# Worked example: tracing an Amazon Bedrock 403 in Claude Code

A developer uses Claude Code v2.1.273 with Amazon Bedrock and long-lived habits around an SSO sign-in. She has no `awsAuthRefresh` refresh command configured. One morning a request fails with a message that begins `AWS authentication failed` and ends with `API Error: 403 ...`. She sees this wording because of her version: before v2.1.273, the message appeared only when `awsAuthRefresh` was configured.

**Step 1: list the possible causes.** Amazon Bedrock returns 403 for an expired security token and also for an authorization denial, such as an `AccessDeniedException` from a missing IAM permission. Claude Code can't tell which one occurred, so its message recommends a refresh and also a check of AWS permissions and model access.

**Step 2: read the hint.** Had Bedrock said she lacks access to the model with the specified model ID, the hint would have told her to enable the model for her account and region in the Amazon Bedrock console. Had it said credentials are managed by this environment, she would retry or contact her administrator. Neither appears.

**Step 3: refresh.** With `awsAuthRefresh` set, she would run the command named in the message. Without it, she renews the credential herself, which in her case is the SSO sign-in. For others it could be access keys, an API key, or a proxy token. The 403 persists, and a refresh fixes only an expired token.

**Step 4: check identity and access.** She confirms which identity her requests use:

```bash
aws sts get-caller-identity
```

She then verifies that the required IAM permissions are attached to that identity and that the selected model is enabled for her account and region.